**Q: I'm running `/claude-api build-eval` for my Claude app. What will I actually have when it finishes, and does it need yet another run after the pilot?**

By the handover step of the `/claude-api build-eval` workflow you have four things: an input set that you reviewed, a grading method that you validated, a runnable script, and a baseline number. The baseline is the score from a full run of the eval against the model you care about, and the workflow does that run proactively, without waiting for you to ask.

Whether a new run is needed depends on the pilot, the trial run made earlier in the workflow. If the pilot already covered the whole input set, its results are reused as the baseline. If it covered only some cases, the full set is run at handover.